Recovery from a revoked or disabled customer-managed key (CMEK) on Claude Platform takes one of two actions: re-enable the key, or restore Anthropic's access to it. The CMEK is the key from your own key management service that encrypts the workspace's data. Two effects of the interruption remain afterward. Requests that failed while the key was unusable are not retried, and retention periods continued to run through the whole time the key was off.